**I heard customer-owned storage in Enterprise Frontier Safeguards is free. So there's nothing to budget for?**

That's only half right. Anthropic charges nothing for customer-owned storage in Enterprise Frontier Safeguards (EFS, in beta). The bucket sits in your own cloud account, though, whether on Amazon S3 or Google Cloud Storage, so your cloud provider bills you for it. Expect charges for storage, reads, writes, and key operations on the encryption key that protects the bucket. Any applicable network transfer is billed as well. Plan for those items on your cloud bill.